An average of 204 hours and $21,500 in salary costs per year is what auto-generated receipts and documentation save an individual finance team, according to an Anthropic case study. Across all customers, the study puts annual salary savings at $56.5 million. These are results for customers of Brex, the spend management platform that runs Claude in Amazon Bedrock.